Adding files to Egnyte is covered by `upload_file` and `get_upload_url`. Organizing content is covered by `create_folder`, `set_file_metadata`, `list_metadata_namespaces` and `list_projects`. An AI agent gets these six tools from the Egnyte MCP server, whose Claude marketplace listing names them as part of its tool set for content in an Egnyte domain.